The `usage` object in a Claude API response reports prompt cache activity in three fields. `cache_creation_input_tokens` counts tokens written to the cache by this request, billed at a write premium of about 1.25×. `cache_read_input_tokens` counts tokens served from the cache, billed at a discounted price that differs by model. `input_tokens` counts tokens that were not cached and were processed at full price.